# Editing a draft runbook for the Compliance API

A teammate drafted four runbook lines for Claude Compliance API failures. Each one needed a correction before publication.

**Draft:** "On any 401, create a new key."
**Edit:** A 401 `authentication_error` calls for a new key in three situations: the key was deleted, the key expired, or our stored copy of the secret is wrong. The last case can't be repaired by viewing the secret again, because the full secret is displayed only once. A key that was only disabled can be re-enabled and kept.

**Draft:** "`API key has been deactivated.` means someone disabled the key, so switch it back on."
**Edit:** Disabled keys and deleted keys produce this identical message. Check which state the key is in first. Re-enabling works for the disabled key, while a deleted key cannot be restored.

**Draft:** "A 403 on a delete means the key lacks a scope."
**Edit:** For a project in the new projects experience, a project or file delete can return a 403 that has nothing to do with scope, because organization settings can refuse the delete. Such a response usually carries an error code, which the API places in `error.details.error_code`. Look for it before requesting a different key.

**Draft:** "If a scope is missing, create a Compliance Access Key that has it."
**Edit:** Add a condition. A standalone Claude Console organization, meaning one with no parent organization, can't create a Compliance Access Key (`sk-ant-api01-...`), so the step does not apply there. That organization can query the Activity Feed with a Console Admin API key (`sk-ant-admin01-...`) created while the Compliance API was enabled.